The US K-12 Public Sector Addendum is an additional agreement accepted by public schools, districts, and charter schools that set up Claude for Teachers. It adapts the K-12 terms for public entities. For example, the law of the entity's state governs, and arbitration and indemnification don't apply when state law prohibits them. The addendum leaves the handling of student data unchanged, and individual teacher accounts are outside its scope.